Caching alone left Anthropic's Claude Sonnet 5 triage agent at $0.57 USD for 20 issues and $1.38 USD for the long variant, as three-run means built from usage fields at that model's list prices ($2.50 USD per million tokens for cache writes and $0.20 USD for cache reads, the latter varying by model). On August 19, 2026, resizing images and adding tool search removed another 26% and 21%. The 20-issue job thus ended 88% below its $3.36 USD uncached cost. Anthropic calls that pair of techniques input trimming.